**OneLogin's standard Email field and Claude**

The standard Email field in a OneLogin user profile is designed to hold a valid email address, which makes it the most reliable value to send Claude and the recommended one for both SCIM provisioning and SAML single sign-on. Two situations call for switching to it: the Username field contains a short name or employee ID rather than an email, or mapped custom user fields are blank for some people. This guidance covers Claude Enterprise plans and Console organizations using SCIM provisioning.